# Troubleshooting: surprises after a claude.ai import into Claude Desktop on 3P

**A chat mentions an attachment, but the file is missing.**
This is expected in Claude Desktop on third-party (3P). claude.ai's security policy keeps the contents of conversation attachments and project knowledge files out of a member's own export, so only the messages that referenced the file survive. Switching between **Sign in to claude.ai** and **Choose a downloaded file** changes nothing, as the policy governs both. File contents exist only in an organization-level export, which a workspace owner alone can request.

**An artifact's older drafts are gone, or part of the content is absent.**
Check the conversation's output files. The import keeps just the final version of each artifact, and of each file Claude wrote with its file-creation tool. If the conversation's artifact content went past a size limit, the rest wasn't imported, and a notice in the conversation tells you so.

**Claude can't read the project's folder in Chat.**
A folder that the import placed on a project is unreadable in Chat until you add it to the project again, from the project's page. Start a new conversation in the project afterward.

**A prompt appears when you send the first message.**
Which prompt you get depends on where the session began:

* **Resume imported session?** appears for conversations from claude.ai, and for any other imported session that didn't start under this app's earlier third-party configuration on this computer. Click **Trust and resume**.
* **Continue this conversation?** can appear for a session that did start under that earlier configuration on this computer. Click **Continue**. Such a session may also continue without any prompt.